**Which kinds of Claude Code sessions got lighter on memory in December 2026?**

*I run long headless jobs and also keep a pile of MCP servers connected. Did any release deal with RAM use for setups like mine?*

Claude Code 2.1.336, dated December 3, 2026, covered both of your cases. It improved memory use in these situations:

- terminal sessions that were resumed
- sessions with many MCP (Model Context Protocol) servers
- sessions with Remote Control turned on
- longer `claude -p` runs and longer Agent SDK sessions
- conversations that had been compacted
- the `/usage` command

Your long jobs fall under the `claude -p` and Agent SDK item if you run them either way, and your server setup falls under the MCP item. Check what you have installed with `claude --version`.